**I usually parse API responses into my own tidy structs and rebuild the history from those. Any danger doing that with Claude's replies in a tool loop?**

Yes. When you send an assistant turn back to Anthropic's Messages API on the next request, Claude requires the blocks it sent to return unchanged, and that includes the `signature` on a thinking block. If you deserialise the reply into a narrower type and serialise it again, any field your type does not model is dropped, so what goes back is no longer what Claude sent. The Rust Model Context Protocol (MCP) client tutorial (docs version 2026-07-28), which uses `claude-haiku-5-5`, avoids the problem by keeping reply content as raw `serde_json::Value` blocks:

```rust
#[derive(Deserialize)]
struct MessagesResponse {
    content: Vec<Value>,
}
```